The Discover tab in Customize > Plugins is where Claude shows the plugins that are available to a user. The listing includes any plugins that the user's organization has distributed through a marketplace. Plugins that a colleague shared directly with the user are listed separately, under "Shared with you" in Customize > Plugins.